**Keeping a few hobbies apart on a free account**

Marisol uses a free Claude account and keeps pasting the same notes about her vegetable garden, her book club and her Spanish lessons into each new chat. She assumes that anything more organized would require paying.

Projects in Claude fit her need, and they are open to every user, including people on free accounts. A project has its own knowledge base, where uploaded documents are used across all chats inside that project, so her planting notes could be uploaded once to a garden project.

The limit to plan around is the count: a free user can create five projects at most. Marisol's three topics fit with two to spare. To begin, she goes to claude.ai/projects, clicks "+ New Project" and sets up the first one.